In her first month, a trainee solicitor is asked to prepare a document for a client. She doesn't yet know which of the firm's forms applies or which details that form will ask for.

If the firm uses Smarter Drafter, the Smarter Drafter MCP, listed as a plugin in the Claude marketplace, handles both questions once she describes her need in a prompt. Claude first identifies the right automation, meaning the automated template, from her Smarter Drafter account. It then retrieves the full field schema, which is the complete set of fields that the form contains. With the schema in hand, Claude asks only the questions required to complete it. The trainee answers those questions in the conversation, and her answers go on to Smarter Drafter's assembly engine.